Mei runs events for a conference company. Her developer uploads each event's draft schedules and speaker notes to Anthropic's platform, and once an event is over, nobody needs those drafts. She asks whether an upload can simply have an end date.

It can. In Anthropic's Files API, a file can carry an optional expiration. Anthropic's changelog introduced this when the Files API left beta, and it states the effect plainly: after the expiration, the file's content can't be retrieved through the API.

Because the expiration is optional, Mei's developer can give one to the throwaway drafts and leave it off the material she wants to keep using. The caution follows from the same rule: if a draft might be needed later, the team should keep its own copy, since the API will not return the content once the file has expired.